Asking "When am I free this week for a 30-minute meeting?" calls for calendar event details, "Add milk and eggs to my grocery list" calls for existing Reminders lists and items, and "What's nearby for dinner?" calls for the current location. In each case only the data necessary for that particular request is accessed. This per-request rule governs how Claude for iOS works with the device's apps. Two limits apply: the location tool is currently unavailable to Team and Enterprise plan members, and Claude works only with items inside existing reminder lists, without creating or editing the lists themselves.